A backend developer is puzzled: if a cloud-hosted coding agent never holds her real repository credentials, how can it push its changes at all, and what stops it pushing to the wrong branch? Claude Code on the web, released by Anthropic on October 8, 2025, uses a custom proxy service that transparently handles all git interactions. Inside the session's isolated sandbox, the git client authenticates to this service with a custom-built scoped credential. The proxy verifies that credential and checks the contents of the git interaction, for example ensuring that it is only pushing to the configured branch. Only then does it attach the right authentication token and send the request on to GitHub. Sensitive git credentials stay outside the sandbox throughout.